A design spec that needed very minimal edits to be usable, and a rewritten prompt that the engineer liked better than his own version, were two results reported from Ramp's use of Claude Opus 5.5. The account came from staff software engineer John Ruelas, who also said the model "writes like a good colleague, and follows our writing rules." Anthropic published his comments on November 12, 2026.